**Our automation gets its token from a federation rule with `org:admin`. With that scope it should be able to invite admins, shouldn't it?**

The scope isn't enough for that. In a Claude Console organization, an access token issued through a federation rule can't manage admins through the Admin API, even with `org:admin`. It can't invite an admin, can't grant a member the admin role, and can't change or remove an existing admin.

Two other credentials can. One is an access token from signing in with the `ant` CLI as an admin, used from a listed address if IP allowlisting is on. The other is an API key, but only after an admin turns on the exception for API keys; a personal or service account key also needs its linked account to be an admin.